**`ldd --version` as a Claude Code install check**

```bash
ldd --version 2>&1 | head -1
```

On Linux, this command reveals which C library (libc) the system uses. Output that mentions `GNU libc` or `GLIBC` identifies a glibc system, and output that mentions `musl` identifies a musl system. It is the first diagnostic to run when Claude Code reports missing shared libraries such as `ld-linux-x86-64.so.2` after installation, because the installer may have delivered the binary variant meant for the other libc. The result determines which of the two repair paths applies.